**Q: In Python I already have `anthropic` installed. Is there a separate Bedrock package to import from?**

No, the import stays `anthropic`. For Claude in Amazon Bedrock, which is the Messages API on the `bedrock-mantle` endpoint, Python adds an extra named `bedrock` to that same package:

```bash
pip install -U "anthropic[bedrock]"
```

Then build the Mantle client with a region and send a message. This example calls Claude Opus 5.5:

```python
from anthropic import AnthropicBedrockMantle

client = AnthropicBedrockMantle(aws_region="us-east-1")

reply = client.messages.create(
    model="anthropic.claude-opus-5-5",
    max_tokens=1024,
    messages=[{"role": "user", "content": "Hello, Claude"}],
)

print(next(block.text for block in reply.content if block.type == "text"))
```

No credentials are passed here, so the client uses `AWS_BEARER_TOKEN_BEDROCK` if it is set and its AWS credential chain otherwise.